**Error: auto mode unavailable for this model**

```text
Cannot set permission mode to auto: auto mode unavailable for this model
```

This error in a Claude Agent SDK application means the session's current model isn't supported by the `auto` permission mode, the mode where a classifier reviews actions before they run. One way to hit it is retrying auto mode right after a model switch dropped the session to `default`. Changing to a supported model resolves it. The calls that produce it are `setPermissionMode("auto")` in TypeScript and `set_permission_mode("auto")` in Python.